**Team memo: how response files get written on Windows machines**

To: reviewers of Safety Cases, Enterprise Frontier Safeguards (beta)

A response file is the JSON document in which we tell Anthropic what we found in a Safety Case. Please don't save one with Windows PowerShell 5.1. It adds a byte order mark to the file, and that mark alone makes the response invalid. Anthropic then treats the case as unanswered.

Two rules make this costly. Anthropic never tells us that a file is invalid, so checking it is our job. Anthropic also counts the first valid response that it reads, and we can't alter it afterward. A broken file can be replaced up to that moment, but only if one of us notices the defect.

This Python snippet, which uses only the standard library, writes the file without a mark and rejects stray fields:

```python
import json

ALLOWED = {"schema_version", "case_id", "submitted_at",
           "determination", "policy_categories", "verdicts"}

def write_response(doc):
    extra = set(doc) - ALLOWED
    if extra:
        raise ValueError(f"fields not allowed: {extra}")
    data = json.dumps(doc).encode("utf-8")
    with open(f"{doc['case_id']}.json", "wb") as f:
        f.write(data)
    return len(data)
```

The snippet covers part of the rules only. Before you upload, also confirm these points:

- The returned size is within 256 kB.
- The content is plain JSON with no key appearing twice, which matters most if anyone edits the file by hand afterward.
- The upload uses the bucket's default encryption.
- The required fields, the categories and any `verdicts` entries follow their own rules.